An HR partner works in an onboarding channel that three Slack workspaces share, all part of the same Claude organization. Claude answers there but notes that it uses the organization's default settings. She wants those defaults adjusted and messages her Slack workspace admin.

The role she needs is a different one. Claude Tag's notice says that a Claude organization owner can change the defaults in Claude Tag settings, at `claude.ai/admin-settings/claude-tag`. In a channel open to more than one workspace, the defaults are the access and settings on the **Slack** page, while anything added to a single workspace or to the channel itself doesn't apply. The owner should keep in mind that the **Slack** page's access and settings apply in every workspace, beyond the onboarding channel.